**A long wait, then a failure that is not an AWS outage**

Mei, a backend developer using Amazon Bedrock, sends a prompt in Claude Code, waits, and finally sees this:

```text
API Error: Could not load AWS credentials · AWS default-chain credential resolve timed out. Check or refresh your AWS credentials and try again.
```

She suspects Bedrock is down, but the problem is on her own machine. The AWS default credential provider chain, the lookup that finds her AWS credentials, didn't produce any within 60 seconds, so Claude Code stopped the lookup and failed the request. Because the failure is in local credential resolution, the request never reached Amazon Bedrock, and the same holds for Claude Platform on AWS and the Mantle endpoint. Mei should run `aws sts get-caller-identity` in the same shell with the same `AWS_PROFILE`. This wording applies from v2.1.267.